**Q: Our Slack admin wants to uninstall the Claude app from a workspace. What happens to the data Claude Tag stored?**

Uninstalling deletes the data Claude Tag keeps on Anthropic's side, the same as disconnecting the workspace: sessions and transcripts, memory, scopes, channel routines and artifacts, and members' account links. It also deletes the app's installation credential for that workspace, and Claude stops responding. Bundles, which belong to your organization, stay, and so do routines members set up in one-to-one direct messages.

Slack Enterprise Grid has an exception. If the Grid is connected to Claude and an org-wide installation also includes the workspace, the data might not be deleted and Claude keeps responding. On a Grid, account links also stay while another of its workspaces, or the Grid itself, is still connected.